**Code review question. A colleague sends both `anthropic-user-profile-id` and `billing_policy`. Isn't one of them redundant?**

Keep both, because they answer different questions in Linked billing (beta, Claude Platform OAuth). On a Claude API request from your app's operator service account, the non-human account that bills linked customers, the `anthropic-user-profile-id` header says which customer's user profile the request is for. The `billing_policy` body field says who pays:

```json
"billing_policy": {"bill_to": "user_profile"}
```

Drop that field while keeping the header, and your organization pays. One exception applies: if Anthropic has limited your organization to billing customers, you can't pay for requests yourself. Requests that send `billing_policy` also need the beta header value `user-profiles-billing-2026-10-01`.